**TRES Finance Plugin for Claude Code: which skills come with it?**

The Claude marketplace listing for the TRES Finance Plugin shows these skills as included:

- `tres-asc845-swap-reprice-skill` reprices swap transaction legs under ASC 845.
- `tres-asset-balance-validation` validates TRES wallet balances against DeBank.
- `tres-cost-basis` manages cost basis calculation.
- `tres-data-collection-commit` triggers on-chain data collection for onboarded wallets.
- `tres-erp-rule-suggestions` guides the creation of ERP accounting rules.
- `tres-explorer-tx-to-ledger` adds a blockchain explorer transaction to the TRES Finance ledger.

Alongside those six skills, the listing includes the TRES Finance connection to the hosted MCP server at ai.tres.finance.